**Q: Cold prospect, never heard of us. How many emails, and when, per the outreach-composer skill in Anthropic's Small Business plugin?**

Four messages over three weeks, each with its own angle and a maximum word count:

- **Day 0:** the trigger, meaning why them, why now, and one small ask. The ceiling is 120 words.
- **Day +4:** a comparable result from a similar customer, with a specific number. The ceiling is 60 words.
- **Day +11:** something genuinely useful that asks for nothing. The ceiling is 80 words.
- **Day +21:** a clean close-out that says you'll stop and leaves the door open. The ceiling is 40 words.